**Creating an agent whose only tool is yours**

To give a Claude Managed Agents (beta) agent one operation of your own and none of the built-in tools, leave the `agent_toolset_20260401` toolset out of `tools` and list only your definition. That definition supplies a name, a description, and a schema for the input, and the value `"custom"` in its `type` field marks it as a custom tool. In this Python example, `location` is a required string:

```python
agent = client.beta.agents.create(
    name="Weather Agent",
    model="claude-opus-5-6",
    tools=[{
        "type": "custom",
        "name": "get_weather",
        "description": "Get current weather for a location",
        "input_schema": {
            "type": "object",
            "properties": {"location": {"type": "string", "description": "City name"}},
            "required": ["location"],
        },
    }],
)
```